The `encoder.py:197` inventory row, written during the toml 0.10.2 Python-to-TypeScript run of anthropics/code-migration-kit-with-claude-code, claimed that the code "misbehaves identically". The skeptic round 1 audit marked that claim FALSE. Python raises a `TypeError` at line 188, whereas a JavaScript `for...in` loop silently does nothing. Since the two behaviors diverge, the audit concluded that the translation must carry a `TODO(port)` marker for the difference.